**Claude Code v2.1.238 and the proxy refusal message**

v2.1.238 marks the point where Claude Code's reporting of a refused artifact tunnel differs. Before that version, when a proxy declined to open a tunnel to the artifact content host, `*.frame.claudeusercontent.com`, Claude Code reported a generic network error. From v2.1.238, the failure appears as a "proxy refused the connection" message, such as `artifact content fetch failed (proxy refused the connection: HTTP 403)`, which includes the proxy's status.